**Two private directories per tenant in a shared agent container**

Every tenant served from a shared container by the Claude Agent SDK needs two paths that are unreadable to all other tenants. One holds configuration, which keeps tenants off a common `~/.claude.json` global config; it is selected with the environment variable `CLAUDE_CONFIG_DIR`. The other is where the agent works. Sessions inherit your application's working directory by default, so name the tenant's directory in `cwd` each time you call `query()`. In TypeScript:

```typescript
declare const tenantDir: string;
declare const configDir: string;

const options = {
  cwd: tenantDir,
  env: { ...process.env, CLAUDE_CONFIG_DIR: configDir },
};
```